`AnthropicVertex` is the Anthropic TypeScript SDK client for Claude Models on Google Cloud (Google managed). The package that provides it is `@anthropic-ai/vertex-sdk`.

```bash
npm install @anthropic-ai/vertex-sdk
```

The "Google managed" label matters, because the SDK supports two Google Cloud offerings. `AnthropicVertex` serves the Google managed one, while Claude Models on Google Cloud (Anthropic managed) has its own beta client, `AnthropicGoogleCloud`, in another package.